Harness effects, as opposed to capability regressions, come from the prompts and scaffolding around a model and not from the model's skill. One can appear when a code-review harness tuned for an earlier model moves to Claude Opus 4.8: measured recall, the share of real bugs that get reported, might initially be lower. A regression is the less likely cause, since Claude Opus 4.8 is meaningfully better at finding bugs than prior models, with higher recall and higher precision in internal evals.